**We shipped a broken build of our company plugin in Claude Enterprise. I assume rolling back means uploading the old files again as a new version, then waiting for it to spread?**

No upload is needed, and there is no delay afterward. The Plugins API for Claude Enterprise organizations lets you pick the served version, meaning the one members receive, with `POST /v1/organizations/plugins/{plugin_id}`. Send an earlier version's ID in `served_version_id` to roll back. A newer ID does the opposite job: it promotes a build that was stored but never served.

Members have the change before the response comes back. The call adds nothing to the version history, and it returns the plugin object. It applies to organization-owned plugins and needs an Enterprise Admin API key with the `write:plugins` scope. A successful call also pins the plugin to the chosen version.